A report script that Aiko wrote crashes with a missing-key error when it looks up the Singapore entry for a customer's encryption settings. She had assumed that all four region codes would always be present.

In the Claude API's Google-managed data controls (beta, `anthropic-beta: google-managed-data-controls-2026-09-01`), which cover Claude on Google Cloud's Agent Platform, an enabled `cmek` (customer-managed encryption key) control carries two maps keyed by region code. `external_key_ids` gives the ID of the External Key configured for each region and leaves out any region with no key:

```json
"external_key_ids": { "us": "ekey_...", "eu": "ekey_..." }
```

The `status` map gives each region's status, and a region that her organization is not offered may have no entry there. Aiko fixes the script by looping over the entries that exist, which also handles regions that Anthropic may add.